**Why are half the values in `group` null when I pull usage from the Claude for Government Analytics API? Is my data broken?**

Nothing is broken. Every row has a `group` object that says what the row is split by. A field in it is `null` in two cases: your request didn't group by that field, or the usage has no value for it. A request with only `group_by[]=model` returns rows like this, shortened:

```json
"starting_at": "2026-10-31T00:00:00Z",
"ending_at": "2026-11-07T00:00:00Z",
"group": {
  "product": null,
  "model": "claude-sonnet-5-5",
  "actor": null
}
```

Here `product` and `actor` (the member) are `null` because the request didn't group by them. The row's `starting_at` and `ending_at` give the period that the row covers, and both are in UTC.